Marcus is exposing a farm cooperative's REST weather endpoint as a Model Context Protocol (MCP) tool. The endpoint returns a plain list of hourly forecasts. A teammate wants to keep boxing lists inside objects, and Marcus needs arguments for returning them unchanged.

MCP proposal SEP-2106 (created 2026-01-06, status Final) supplies three. It argued that limiting `structuredContent`, a tool's returned JSON value, to objects added unnecessary nesting to responses, conflicted with common REST API patterns, and prevented direct schema validation of array responses. Its own illustration was a weather tool returning hourly forecasts:

```json
[
  { "hour": "09:00", "temp": 68, "conditions": "sunny" },
  { "hour": "10:00", "temp": 72, "conditions": "partly cloudy" }
]
```

Under SEP-2106, Marcus returns that array as `structuredContent` and describes it in `outputSchema`, the tool's result schema. The proposal is a historical record, so the current MCP specification and changelog decide the actual requirements.